The reference file `marketplace-considerations.md`, part of the command-development skill in the plugin-dev plugin of the anthropics/claude-plugins-official repository, includes a feedback template for Claude Code slash commands meant for distribution. After the command's results, the template asks how the experience was and lists four ratings. A user answers with one of the emoji or with `/command feedback`, where `/command` is a placeholder for the real command's name.

```markdown
Rate this command:
- 👍 Helpful
- 👎 Not helpful
- 🐛 Found a bug
- 💡 Have a suggestion

Reply with an emoji or:
- /command feedback
```